**Questions and answers: finding your place in "AI Fluency for creative work"**

*Where is this course offered, and how does it end?*
"AI Fluency for creative work" is a Claude Academy course. It closes with one course quiz, marked Quiz 1 of 1 with a listed length of 6 minutes, and a completion badge comes after the quiz.

*I am looking for "The production lens". Which section has it?*
That lesson is in The Creative Lenses, where it follows "The creative value lens". Those two lessons make up the whole section.

*Which section teaches "The 4D Framework"?*
The AI Fluency Framework does. It is the third section, directly after The Creative Lenses.

*Why does "Putting it all together" appear twice in the outline?*
The phrase names both a section and a lesson inside that section. The section opens with "AI roles as Delegation outcomes" and ends with the lesson "Putting it all together". That second lesson is the one shown as the previous lesson on the quiz page, so it is the final lesson before the quiz.

*How many sections are there in total?*
There are seven. The course begins with Introduction, then runs through The Creative Lenses, The AI Fluency Framework, The Inner Loop, The Outer Loop and Putting it all together, and it ends with Conclusion and badge.